**Q: Checking my understanding: /generate-status-report in Atlassian MCP doesn't only draft a project update, it publishes it too?**

Correct. The `/generate-status-report` skill both creates and publishes project updates. It is one of the skills available in Atlassian MCP, the Claude marketplace plugin that connects Claude Code to Atlassian Cloud products including Jira, Confluence and Compass. Generating status reports is among the tasks the plugin's listing says you can do through natural language commands, and one of its example prompts shows a request of this kind: "Generate a weekly status report for the Engineering project and publish to Confluence".